`session.status_rescheduled` and `session.status_terminated` both can follow an error in a Claude Managed Agents session (webhooks are in beta), but they differ. The first reports a transient error with an automatic retry under way. The second reports that the session has ended, from an unrecoverable error or from being archived. Also among the session webhooks are `session.updated`, for changed properties like the name or configuration, and `session.outcome_evaluation_ended`, for the completed outcome evaluation of one iteration.